No polling loop, thread listing or event subscription will hand a developer the exact instructions an agent composed for a multi-phase run. Only the authoring agent can supply them, in reply to a message sent to its session, and that reply costs a turn like any other. These instructions are the dynamic workflow, part of Claude Managed Agents (beta header `managed-agents-2026-04-01`). Because the exchange is paid and happens in the user's session, an assistant or colleague acting for the user needs the user's consent to the cost before sending it, if earlier consent doesn't already extend to it.